Somatic mode in nf-core/sarek 3.7.1 works on a tumor-normal pair and is selected through the tools passed to `--tools`: `mutect2` (GATK Mutect2), `strelka` (Strelka2 somatic) and `snpeff` (functional annotation). The sarek reference in Anthropic's Bio-Research plugin shows the full command, which also sets the Docker profile, the samplesheet, the `results` output folder and the GRCh38 genome:

```bash
nextflow run nf-core/sarek -r 3.7.1 -profile docker \
    --input samplesheet.csv --outdir results --genome GRCh38 \
    --tools mutect2,strelka,snpeff
```